**Q: I saw `seat_tier_changes_cancelled` in our activity feed. Does that mean someone cancelled our seats or undid a purchase?**

It means something narrower. In the Compliance API, `GET /v1/compliance/activities` returns `seat_tier_changes_cancelled` to record that scheduled seat tier downgrades were cancelled. What got called off was a planned move to a lower tier.

The record contains an `actor` and the optional fields `id`, `created_at`, `organization_id` and `organization_uuid`. It has no fields specific to the type, so it doesn't itemize the downgrades involved. Seat tier purchases and upgrades on a subscription are tracked under a different type, `seat_tiers_purchased`.